**Meeting notes: platform review of the Claude Managed Agents session event stream**

*Purpose.* The team reviewed where the session event stream runs, which models it accepts and how it retains data. The stream is the channel through which an application follows and directs a Claude Managed Agents session.

**Item 1: release status.** The feature is in beta, and its beta header is `managed-agents-2026-04-01`. One attendee asked whether the status changes by platform. It is beta on all four platforms that offer it:

- Claude API
- Amazon Bedrock
- Claude Platform on AWS
- Claude Models on Google Cloud (Anthropic managed)

**Item 2: models.** The team checked its configured model IDs against the supported set.

| Family | Supported IDs |
| --- | --- |
| Haiku | `claude-haiku-5-5`, `claude-haiku-4-5-20251001` |
| Sonnet | `claude-sonnet-5-6`, `claude-sonnet-5-5`, `claude-sonnet-5`, `claude-sonnet-4-6` |
| Opus | `claude-opus-5-6`, `claude-opus-5-5`, `claude-opus-5`, `claude-opus-4-8`, `claude-opus-4-7`, `claude-opus-4-6`, `claude-opus-4-5-20251101` |
| Mythos | `claude-mythos-5-2`, `claude-mythos-5-1`, `claude-mythos-5`, `claude-mythos-preview` |
| Fable | `claude-fable-5-2`, `claude-fable-5-1`, `claude-fable-5` |

Two entries carry a date suffix, `claude-haiku-4-5-20251001` and `claude-opus-4-5-20251101`, and the team agreed to copy them exactly.

**Item 3: retention.** A session is a stateful resource, and its transcript stays until someone deletes it. The feature is not eligible for Zero Data Retention (ZDR). Self-hosted Managed Agents under Legacy ZDR is the sole exception.

**Actions.**

1. Record the beta header value and beta status in the service's configuration notes.
2. Validate model IDs against the table at review time.
3. Assign an owner for deleting transcripts of finished experiments, since they persist otherwise.